Turning on **Chat and Cowork unified** gives it to everyone with a User, Admin, or Owner role, and an organization may prefer to leave it off. Such an organization can still offer Claude Science (beta), at the cost of a smaller feature set. Its admin skips both the **Chat and Cowork unified** step and the standard **Set up** step, and instead sets up Claude Science for Cowork.